**How an incoming MCP event POST is authenticated and routed**

Before a POSTed event reaches the code iterating over a subscription, its Standard Webhooks signature is verified and its timestamp is checked for freshness. Verification needs the correct secret, which is found using the value of `X-MCP-Subscription-Id`. The event is then handed to the matching subscription iterator. In the non-normative SDK guidance of MCP SEP-3415 (the Events extension, created 2026-10-05), the component responsible for these steps is the webhook receiver, and a forward proxy can fill that role.